Claude for PowerPoint can produce sections and summaries for consulting deliverables from short prompts. Examples include:

- "Build a market sizing section with TAM, SAM, SOM slides."
- "Create a competitive landscape slide comparing 4 players."
- "Summarize these survey results."

The add-in is not recommended for final client deliverables without human review, so a person should check this output before it reaches the client.